**Plan-included credits that won't extend a Claude Code session**

A Max or Ultra subscriber who hits a usage limit in Claude Code might look to the credits bundled with the plan each month as a way to keep going. Those credits won't work there, nor in the Claude apps, and they can't fund usage credits (the option for continuing past plan limits) either. The credits under this restriction are the monthly API credits that come with Max and Ultra.